A café owner uses Claude with connected tools to order supplies and tidy up old records. Two steps make him uneasy: money leaving his account and files being erased. He would like the chance to say yes before either one happens.

MCP elicitation can give him that checkpoint, provided his servers support it. A Model Context Protocol (MCP) server that does can stop partway through a call, show a form or send a link, and afterward resume from the same point. The Claude changelog says of this pause, "That lets you sign off on steps like a payment or deleting data." Both of the owner's worries match those examples. In the changelog's illustration from the Claude Code terminal, a server's request appears as a filled form with Accept and Decline.